**Q: Non-lawyer here, no attorney has looked at my redlines yet. What does the claude-for-legal vendor-agreement-review skill give me at that point?**

You get a one-page brief to take to an attorney. Anthropic's claude-for-legal vendor-agreement-review skill tells Claude to cover the counterparty, the agreement type, the specific redlines proposed, the playbook positions behind each one, the fallbacks, and what to ask the attorney before the package leaves. If you need to find a lawyer, it points you to your professional regulator for a referral service. Its examples are a state bar in the US, the SRA or Bar Standards Board in England & Wales, a Law Society in Scotland, Northern Ireland, Ireland, Canada or Australia, or your jurisdiction's equivalent.